A backend developer at a small logistics company has started using a Python library for building AI agents, and she keeps spending her afternoons correcting generated code that doesn't match how the library works. She would rather have the code come out right on the first attempt.

The Claude marketplace on claude.com lists a plugin named Pydantic AI, after the library it covers. Its listing says it helps to "Write accurate Pydantic AI code from the start," which is the developer's goal stated almost word for word. The listing attributes this to up-to-date patterns, decision trees and common gotchas that the plugin supplies.

She can find it at claude.com/marketplace/plugins/pydantic-ai. The page offers an install option and a "View source" link to the plugin's source, so she can read what it contains before adding it.